Droids are the Claude-powered agents of Factory, an autonomous software engineering platform listed on the Claude Marketplace. According to Factory's listing, Droids understand codebases and execute work across several stages of software engineering: planning, coding, review, testing, documentation, incident response and more. The list ends with "and more," so these six named areas are not presented as the full extent of what Droids do.